A full configurable schematic that expresses every configuration and operating mode of a chip was the output asked of Claude, written in the Zener schematic language. The input was the chip's documentation, many pages of dense technical writing and figures that Claude had to read and understand. This pairing of input and output defined the agentic task of auto-generating reference designs, which Anthropic and Diode Computers scoped in the joint initiative Anthropic described on December 12, 2025.